Every sourcing decision recorded by Anthropic's claude-for-manufacturing plugin has a name attached to it. If the buyer states a choice among supplier bids without giving one, the `supplier-quote-request` skill asks, because a blank is not accepted. Whatever name the buyer supplies is stored as they gave it. The plugin's supplier-bid contract puts this name in `decided_by`, a required field of the selection record that documents the buyer's decision.